Mei works in a firmware repository full of generated files, so someone long ago set this git option to keep status output short:

```
status.showUntrackedFiles=no
```

With it, git's status leaves out files that are not yet tracked. Mei has hours of new, uncommitted source files in the folder and uses Claude Code in auto mode. She worries that Claude Code will see an empty status and treat the working tree as clean.

Auto mode runs a git status check, and Claude Code 2.1.236 (August 19, 2026) improved it for exactly this case. From that version, the check could no longer be fooled by a repository's `status.showUntrackedFiles=no` setting into reporting a clean tree. Mei can leave the repository's option as it is and confirm with `claude --version` that she is on 2.1.236 or later.